A marketing coordinator at a furniture retailer drops a campaign export into Slack, reads the answer, and then thinks of a second question. With the team's old script she had to resubmit the file and explain everything again, and she saw nothing while it worked.

The Python Slack data analyst bot in the Claude Cookbook (April 8, 2026), built on Claude Managed Agents, handles both problems. When someone mentions it with a question and a CSV, it works in three steps:

1. It uploads the CSV and starts a Managed Agents session, the run in which the analyst agent works on the question.
2. It streams the agent's progress back to the Slack thread.
3. It posts the finished report to the thread.

Follow-up messages in that thread continue the same session, so her second question goes in as a reply under the report.